**The Register server button in Claude Tag**

**Register server** completes the first step of Claude Tag's **Connect an authorization server** dialog. It stays disabled until you select the checkbox **This authorization server checks that each token's subject belongs to your organization**. Ticking it confirms that your server makes the subject check, the test that an identity token is your organization's, and a server lacking that check must not be connected. Clicking the button registers the token's audience as a gateway, with the connection check (the console's gateway probe) marked **Skipped**.